Every new Deal Desk session gets files mounted, whatever toggles are set: each ID in `ids.files` becomes an entry such as `{ type: "file", file_id, mount_path: "targets/0.csv" }`. Memory is optional. Switching on the Memory toggle adds `{ type: "memory_store", memory_store_id: ids.memoryStore, access: "read_only" }`, which attaches the store for reading only. In Anthropic's Claude Managed Agents workshop (cwc-workshops repository), both kinds of entry are placed in the same session-creation parameter during TODO 2, and that parameter is `resources`.